An independent game developer has a launch coming up and keeps staring at an empty post box on X (Twitter). She wants her announcements to sound at home among the players who follow indie games, and she would like help with the writing itself.

The x-content-generator skill fits that need. It is one of two skills in X Content Intelligence, a Claude marketplace plugin powered by Apify, and its job is to generate X content based on community insights and trends.

The skill's description lists requests it is meant for, including "write a tweet", "create X content", "generate posts for X" and "draft a thread". With X Content Intelligence added to Claude, the developer could say "draft a thread" about her launch, or "write a tweet" announcing the release, since those are the kinds of requests x-content-generator is designed to handle.